**Q: I mostly work in auto mode, and sometimes `bypassPermissions`. I'm fine with Claude occasionally leaving the sandbox, but I'd like to be asked first. Can Claude Code do that?**

It can. When Claude retries a command outside the sandbox, it uses the `dangerouslyDisableSandbox` parameter, which `sandbox.allowUnsandboxedCommands` permits by default. A prompt for that retry is not guaranteed: your permission mode and your permission rules determine whether Claude Code shows one.

To be prompted on Bash retries in auto mode and in `bypassPermissions` mode, add an ask rule with this exact pattern to your permission rules:

```text
Bash(dangerouslyDisableSandbox:true)
```

The rule leaves retries possible but puts them in front of you. Setting `sandbox.allowUnsandboxedCommands` to `false` is the option for turning them off instead.